**The stored-comment cause of the loading message**

"This attestation may have a comment that couldn't be loaded" can trace back to a single stored comment that claude.ai's Security posture page cannot load. The page loads all of an organization's comments together, so that one failure puts the message in front of every member. Reloading might not end it. The page also gives no indication of which comment is responsible.